**Waiting on an organization owner's approval**

A developer who isn't an owner of their GitHub organization can start the install for one of its repositories but can't finish it alone. GitHub forwards an install request to an organization owner, and the repository stays unusable in the project until the owner says yes. This rule applies to the Claude GitHub App, which Claude Code Projects (public beta; Pro, Max, Ultra, Team, and Enterprise) need on the repositories they work with. Completing that install on an organization's repository is reserved for organization owners.